**Telling Claude what a part is through its label**

For Claude to know what a given part of a prompt is, the label around that part has to describe its contents. Text that holds the old returns policy suits `<old_policy>`, and text that holds your request suits `<instructions>`. You pick these words yourself when building on Claude Platform, because there is no official list of names for XML tags, the angle-bracket labels used in prompts.